Before a plant operator at a water treatment works enters her login details into a new desktop tool, she asks the site's IT administrator two things: where will they be kept, and where will they be sent? The tool would let Claude reach the site's Litmus Edge industrial devices.

The tool is Litmus MCP, an extension on the Claude marketplace that bridges Claude Desktop to a Litmus MCP Server, which the user runs on their own network. Its listing addresses both questions directly: "your credentials are stored in the operating system keychain and sent only to that server."

The administrator can pass on both halves as the listing's claim. For storage, the credentials go in the operating system keychain. For transmission, the single destination is the Litmus MCP Server that the site runs on its own network. The listing points to https://github.com/litmusautomation/litmus-mcp-server for that server.